`/events` and `/stream` are the two path endings under a session thread in Claude Managed Agents (beta) that deliver its events. A session thread is the event stream of one subagent in a multiagent session. The first ending is ListThreadEvents, which returns past events in pages. The second is StreamThreadEvents, which sends the thread's events over SSE (server-sent events). Both use `GET` and need the `anthropic-beta: managed-agents-2026-04-01` header.

```http
GET /v1/sessions/{session_id}/threads/{thread_id}/events
GET /v1/sessions/{session_id}/threads/{thread_id}/stream
```